Inventory counts go stale within hours at a bicycle parts wholesaler, yet its reorder agent on Claude Opus 5.6 still carries every stock query it has made. One result has to survive: the supplier terms fetched at the start.

Context editing, a beta feature of the Claude API, removes old tool results. Send the request through `client.beta.messages.*` with beta `context-management-2025-06-27`, and add this strategy:

```json
{
  "context_management": {
    "edits": [{"type": "clear_tool_uses_20250919"}]
  }
}
```

The supplier terms need attention, because Claude Opus 5.6 and Claude Sonnet 5.6 get no warning before tool results are cleared. Cleared content is removed with nothing in its place. The developer has two options: test that the model writes the terms to memory before the clearing happens, or list the supplier-terms tool in `exclude_tools`.